**Q: I came across a postmortem for INC-2037 in the anthropics/oncall-kit repo, about a skipped canary. Was that a real outage at Anthropic?**

No. The file `test-fixtures/corpus/postmortems/PM-INC-2037.md` in the anthropics/oncall-kit GitHub repository is a test fixture: a short sample postmortem whose title is explicitly marked fictional, "Postmortem: INC-2037 canary skipped (FICTIONAL)". In its invented story, a pipeline bug skipped the canary and a bad build went wide; the gate was fixed and a canary-required check was added, with Kai owning the work and release-eng reviewing it. Both the incident and the people named are made-up sample data, so none of it describes a real event. On-Call Kit itself is a reference implementation that puts Claude in a team's incident channel.